**Q: What if the shipment wouldn't even show up until after my season is over? And can I keep a little extra past the end date?**

The inventory-planner skill in Anthropic's Small Business plugin addresses both cases. Where the season ends before the stock could land, Claude is told not to order at all, to say that plainly, and to put the item on the watch list for next season with the decide-by date already attached. Carrying a few days of stock past the season's end date is acceptable when the owner asks for it, on the condition that Claude states the extra in the plan and does not add it silently.